A data engineer at a furniture retailer has thousands of product descriptions to run through Claude. His Ruby script loops over them and sends one request after another. He would rather hand the work over as a group, and remove old groups once he has finished with them.

The Message Batches API fits this job, and the Anthropic Ruby SDK (anthropic-sdk-ruby) covers it. Version 0.1.0-alpha.1, an alpha release dated 2025-04-08, added support for the Message Batches API. That release also added the message batch delete endpoint, which handles his cleanup step, and gave the client support for the results endpoint.

He can replace the home-made loop with the SDK's batch support and use the delete endpoint for batches he no longer needs.